**Q: I came across "React Spectrum (S2)" while looking through Claude plugins. What is it for?**

React Spectrum (S2) is a plugin listed in the Claude marketplace on claude.com, and its stated purpose is to "Build apps with Adobe's React Spectrum component library." React Spectrum is the name of Adobe's component library, and the plugin shares that name. It supports app building by providing tools for browsing the React Spectrum (S2) documentation, including its pages, icons, illustrations and styling token values. The marketplace listing, at https://claude.com/marketplace/plugins/react-spectrum-s2, has an "Add to Claude" link that opens in a new tab.